**Passing environment variables to Claude Code chat panel sessions in VS Code**

Chat panel sessions in the Claude Code VS Code extension can receive environment variables written as `name` and `value` pairs in a list that starts out empty (`[]`). One variable needs care. For `CLAUDE_CONFIG_DIR`, the extension leaves `~` unexpanded and disregards relative paths, so write out the full absolute path. The setting that holds this list is `claudeCode.environmentVariables`.

```json
"claudeCode.environmentVariables": [
  { "name": "CLAUDE_CONFIG_DIR", "value": "/Users/sam/work-claude" }
]
```